To save database connections, a language-learning app's team plans to point its agent servers at a pooler that shares connections in transaction mode. Before the cutover, a developer checks whether every server connection can go through it.

Two can't. A self-hosted Claude Managed Agents server with `store.backend: postgres` holds one connection on which it listens for notifications, configured by `store.listen_database_url` (`CMA_STORE__LISTEN_DATABASE_URL`). The server's `migrate` command uses the string in `store.migrate_database_url` (`CMA_STORE__MIGRATE_DATABASE_URL`). A connection pooler in transaction mode can't carry either of these connections.

Both settings default to the value of `store.database_url`. If that main string names the pooler, the listener and `migrate` inherit it unless they are overridden. The developer therefore gives each of the two settings a connection string that avoids the transaction-mode pooler.